# Common Mix-Ups About Claude Academy's Claude Platform Courses

**"I am looking for the tool use course among the Start here courses and cannot find it."**

It is listed elsewhere on the page. At academy.claude.com/products/platform, the "Start here" group holds exactly three courses: Claude Platform 101, Building with the Claude API, and Introduction to Model Context Protocol. The course titled "Tool use with the Messages API" appears further down, under "Learn more". It consists of 9 lessons and 1 quiz.

**"I assumed the Model Context Protocol consists only of tools."**

Tools are one of three core primitives in the Model Context Protocol (MCP). The other two are resources and prompts. All three serve to connect Claude to external services, so a summary of MCP that names only tools omits two of its core primitives.

**"Two courses mention tools. Which one do I open?"**

Check whether your question concerns the Messages API or MCP. The 9-lesson course "Tool use with the Messages API" names the Messages API in its title. Tools as an MCP primitive, taught alongside resources and prompts, belong to Introduction to Model Context Protocol, which is one of the three "Start here" recommendations.

**"I am new to Claude Platform and the list looks long."**

Narrow it to the "Start here" group. Claude Academy recommends those three courses as the place to begin, and it lists them in this order: Claude Platform 101 first, Building with the Claude API second, and Introduction to Model Context Protocol third.